A craft brewery's menu tool asks a model for two things per beer: an HTML description card and an SVG label sketch. The developer wants both visible on a custom page for an eval run with Claude's eval and hillclimb workflow, and her first idea is to paste them into the page body.

Model output counts as data, never markup, so each format has one permitted container. HTML written by the model goes only in the `srcdoc` of an `<iframe>`, escaped like any other attribute value, and the `sandbox` attribute has no `allow-` flags. SVG written by the model goes only in an `<img>`.

```html
<iframe sandbox srcdoc="&lt;h2&gt;Pale Ale&lt;/h2&gt;"></iframe>
<img src="data:image/svg+xml;base64,...">
```

The `<img>` uses a `data:` URI because the page's Content-Security-Policy permits only `img-src data:`.